**Runway Agent: a timeline from launch to roadmap**

Runway Agent is the Runway product that turns a brief into finished media, with Claude reading the brief and planning the piece. This sequence follows Anthropic's customer story on Runway, which gives months without years.

**June.** Runway launched Runway Agent with the aim of making high-quality media available to anyone.

**Since July.** The share of Agent video sessions that turn into a finished piece has risen by about 20%. A finished piece here means several shots together with voice, music or an edit.

**At the time of the customer story.** New users arriving at Runway land in Runway Agent, and most of the creation that takes place on Runway happens there.

**Planned next.** Runway intends to have the agent carry jobs forward by itself. Ads that refresh on a schedule are the planned starting point.

**Expected as media models advance.** Media models are the generative models that produce video, images and audio. Runway expects Runway Agent to get better with each advance in them, including advances in the models that Runway builds. It describes two directions:

- Faster models would make the agent more of a live collaborator that creates a shot in seconds, letting users try an idea and change direction on the spot.
- Models that hold the same character, product or style across every shot would let the agent take on bigger work.

The last two entries are Runway's plans and expectations, while the earlier entries are reported events and results.